Picture a logistics dashboard whose PHP backend follows an agent that reviews delivery routes. After a dropped connection, the code reads the history and only then starts listening again. Now and then an event goes missing.

The order is the cause. A Claude Managed Agents session stream only delivers events that occur after it opens, so anything that happens between reading history and opening the stream is missed. With the PHP SDK's beta namespace, open the stream first so that it is buffering, list the history second, and iterate the stream last.

```php
$streamingClient = new GuzzleHttp\Client(['stream' => true]);

$stream = $client->beta->sessions->events->streamStream(
    $session->id,
    requestOptions: ['transporter' => $streamingClient],
);

$seenEventIds = [];
foreach ($client->beta->sessions->events->list($session->id)->pagingEachItem() as $event) {
    $seenEventIds[$event->id] = true;
}

foreach ($stream as $event) {
    // skip IDs already seen, handle the rest
}
```

The streaming Guzzle transporter is needed because PHP's default buffered PSR-18 client never returns for this open-ended stream.